After moving most of its workspaces to a newer encryption key, a concert-venue booking platform tries to drop the old one from its list on Claude Platform on AWS. The request is rejected even though the role has the right permission, and a teammate worries that success would have switched off the key for their other AWS systems.

The call is `DELETE /v1/organizations/external_keys/{id}`, authorized by the `DisableKey` IAM action, with the URL-encoded KMS key ARN as `{id}`. It removes a customer-managed encryption key (CMEK) registration, the organization's record that this AWS KMS key ARN is registered. The key in AWS KMS is not changed or disabled.

The rejection is by design: `DisableKey` is refused while any workspace still uses the key. The team has to reach a state where no workspace uses it and then repeat the request. The action is account-scoped and needs `Resource: "*"`.